**Q: Where do the traffic-light colors in the business pulse come from, and what shows up when a tool sends back nothing?**

The business-pulse skill in Anthropic's small-business plugin tells Claude to assign each section of the one-page snapshot a green, yellow or red status (🟢/🟡/🔴). The cutoffs for those colors are defined in the file `reference/thresholds.md`, which Claude is told to read during Step 2, when it computes the metrics. When a source returned nothing, the skill has Claude mark that metric "n/a" and note it in the appendix, so you can tell which figures had no data behind them.